**A long contract comparison stops at the half-hour mark**

A developer at a logistics company runs a job that compares dozens of supplier contracts with `claude-opus-5-5` on Claude Models on Google Cloud (Anthropic managed). She enabled Resumable Messages, the beta feature (header `resumption-2026-10-08`) in which a paused turn can return a resumption token for a later request to continue from. Yet her longest job ended after 30 minutes and left her nothing to resume with.

The platform explains the symptom. The server timeout, meaning how long the API works on one request, is 60 minutes by default. On the Anthropic-managed Google Cloud offering, a request can end after 30 minutes, before that default is reached, and a request that ends this way carries no resumption token. Setting `server_timeout_minutes` between 15 and 29 lets her turn pause first.